`@browser` tasks in the Claude Code VS Code extension run in new tabs that Claude opens in the user's Chrome browser. Those tabs share the browser's login state. As a result, Claude can access any site the user is already signed into. A task is started by typing `@browser` and the task in the prompt box, after checking the Claude in Chrome prerequisites.